A freelance marketer's browser is still logged in to a client's account on a social-post scheduler. She adds the scheduler's connector in Claude and signs in as herself. The developer had chosen to disregard existing sessions in this flow and now must decide where her identity gets recorded.

Connector sign-up with Claude, which is in beta, lets you treat a logged-in person as logged out. When they then sign in as someone else, you decide which account to use. Three rules apply:

- Log the person in to the account that you chose.
- Name that account on your permission screen, the page where they allow Claude access.
- Don't store the `sub`, the identifier that you use to look up the person after validating the ID token, on the account that the browser was already logged in to.

Here, her `sub` must stay off the client's account.